Users of Claude Desktop on third-party (3P) may open the new-task page and find a folder already chosen for them, with no trust prompt shown for it. They remain free to remove that folder. An administrator produces this by writing the folder's entry in the `allowedWorkspaceFolders` allowlist as an object, giving the location in the required `path` field and setting `isDefaultSelected` to `true`.